Each `ClaudeLanguageModel` instance carries its own set of server tools (web search, web fetch and code execution, which run on Anthropic's infrastructure). Claude for Foundation Models, a beta Swift package for Apple's OS 27 betas, puts the setting there because `LanguageModelSession` is Apple's type. Varying the set by conversation therefore means constructing one instance per set:

```swift
let searchModel = ClaudeLanguageModel(
  name: .sonnet5, auth: auth,
  serverTools: [.webSearch(maxUses: 5)]
)
let codeModel = ClaudeLanguageModel(
  name: .sonnet5, auth: auth,
  serverTools: [.codeExecution]
)
```